A technical writer is auditing how-to articles in Confluence. She wants each match to come back with its labels and version details, and the list is longer than one response holds. The endpoint for this, per the confluence plugin's API reference in Anthropic's claude-tag-plugins repository, is the v1 `GET /rest/api/content/search`, which searches pages, blog posts, attachments and comments.

Its `cql` parameter, a Confluence Query Language expression, is required. It also accepts `cqlcontext` (JSON with `{"spaceKey","contentId","contentStatuses"}`), `expand`, `cursor` and `limit`.

The `expand` parameter adds detail to results. Useful values are `space`, `version`, `body.view`, `body.storage`, `history`, `metadata.labels`, `ancestors` and `children.page`; her audit calls for `metadata.labels` and `version`. Her `cql` could be:

```
type = page AND space = ENG AND label = "howto"
```

To get the remaining results, she follows `_links.next` from each response.